# Decision Guide: Choosing Claude Agent SDK Constructs for Running, State, Guardrails and Handoffs

When a Python app leaves the OpenAI Agents SDK, several control-flow primitives need a new home in the Claude Agent SDK.

**How do you run the agent?** Replace `Runner.run(agent, msg)` with the `ClaudeSDKClient` context manager. The SDK also has `query()`, a stateless function.

**Who held the conversation before?**
- If you used Sessions, which are client-managed, keep one `ClaudeSDKClient` and reuse it across turns.
- If you used `conversation_id`, which is server-managed, use `resume=session_id`. This resume mechanism is disk-backed.

**Did you validate the user's message?** An `@input_guardrail` has two possible ports:
- A plain function called before the loop keeps the check visible in your run function and leaves the rejection message under your control.
- A `UserPromptSubmit` hook fires before the prompt reaches Claude and can block it. When it blocks, `ResultMessage.result` comes back empty and the caller does not see the reason.

**Did you validate the final answer?** Turn the `@output_guardrail` into a plain function and apply it to `ResultMessage.result` once the loop has finished. Plain-function guardrails remain application code, and nothing is registered on a framework object.

**Did one agent pass work to another?** `handoffs=[...]` maps to `AgentDefinition` together with the Agent tool.

As an example, an expense bot that rejects messages with no dollar amount, remembers earlier turns and needs durable resume would use a plain input function, a reused `ClaudeSDKClient` and `resume=session_id`.